Being an Organization Admin isn't enough to put a Claude Platform workspace under your own encryption key, because the organization as a whole must first be given access to customer-managed keys (CMEK). An organization that doesn't have the beta Enterprise Frontier Safeguards (EFS) has two moves available: ask its Anthropic account team, or submit an application for Enterprise Data Controls. So CMEK access comes through one of two offerings, EFS or Enterprise Data Controls.